One question keeps an interactive-fiction platform's founder awake: if a single publisher misuses the story engine, do all the other publishers lose service too? Every Claude API call currently looks the same from the outside, and so do the founder's own experiments.

User profiles on Claude Platform address this. A user profile stands for one end customer, here one publisher, and has an opaque `uprof_` ID returned by `POST /v1/user_profiles`. When the platform sends that ID on every request it makes for the publisher, Anthropic can tell that publisher's traffic apart from the platform's own usage and from other publishers' traffic. A safety enforcement action, such as a restriction or a ban, can then apply to that one user profile instead of the whole organization.

The founder creates a profile per publisher, stores each ID, sends it on all of that publisher's requests, and checks that those requests carry it.